Lena's own logs say that her ticketing server answered correctly, yet something still goes wrong inside Claude Desktop. Her program is a Model Context Protocol (MCP) server and Claude Desktop is its client, so she suspects a client-side error and wishes she could look inside the app the way she inspects a web page.

She can. Chrome's developer tools (DevTools) are accessible inside Claude Desktop for investigating client-side errors, once a `developer_settings.json` file exists with `allowDevTools` set to true. On macOS she creates it from a terminal:

```bash
echo '{"allowDevTools": true}' > ~/Library/Application\ Support/Claude/developer_settings.json
```

Her teammate on Windows creates the file in PowerShell:

```powershell
'{"allowDevTools": true}' | Set-Content "$env:AppData\Claude\developer_settings.json"
```

With the file in place, Lena opens DevTools with `Command-Option-I` on macOS, and her teammate uses `Ctrl+Alt+I` on Windows.